Failed attempts are billed too, so on hard tasks a model that succeeds more often can make each solved task much cheaper. Lifting the solve rate from 15% to 41% cut the cost per solved task by 56%, from $63 USD to $28 USD, in the upgrade from Claude Opus 4.8 to Claude Opus 5. One version earlier, Claude Opus 4.7 solved 7% at $183 USD per solved task. Anthropic took all three measurements at `high` effort on Terminal-Bench 3.